**Zoom Video SDK, Linux: where does the transcribed text show up?**

It is delivered to the `onLiveTranscriptionMsgInfoReceived` callback, which receives an `ILiveTranscriptionMessageInfo*`. From that object, `getSpeakerName()` gives who spoke and `getMessageContent()` gives what was said. A second callback, `onLiveTranscriptionStatus`, reports changes in the state of live transcription as `ZoomVideoSDKLiveTranscription_Status_Start` or `_Stop`. The Zoom plugin's video-sdk/linux skill overrides both:

```cpp
virtual void onLiveTranscriptionMsgInfoReceived(ILiveTranscriptionMessageInfo* info) override {
    const char* speaker = info->getSpeakerName();
    const char* content = info->getMessageContent();
    printf("[%s]: %s\n", speaker, content);
}

virtual void onLiveTranscriptionStatus(ZoomVideoSDKLiveTranscriptionStatus status) override {
    // ZoomVideoSDKLiveTranscription_Status_Start or _Stop
}
```

The first override prints each message with the speaker's name in square brackets.